# Skills in Claude Managed Agents

A skill in Claude Managed Agents is a reusable, filesystem-based resource that gives an agent expertise in a domain. It can carry workflows, context and best practices, and its purpose is to turn a general-purpose agent into a specialist. The agent uses a skill automatically when the skill is relevant to the task at hand.

Skills differ from prompts in scope and in timing. A prompt is a conversation-level instruction suited to a one-off task. A skill loads on demand, so guidance that applies to many conversations does not have to be supplied again in each of them. A team that keeps pasting the same spreadsheet conventions into every conversation is describing a candidate for a skill.

An agent can receive skills by two routes. They can be attached through the `skills` array of the agent, or they can be loaded from a GitHub repository that is mounted on the session.

Two types of skill can be referenced:

| Type | What it covers | How it is referenced |
|---|---|---|
| Pre-built Anthropic skill | Common document tasks: PowerPoint, Excel, Word and PDF | By name, such as `xlsx` |
| Custom skill | Whatever your organization has created through the Skills API | By `skill_id`, with an optional `version` |

The pre-built set is the starting point when the work is producing or handling office documents. Custom skills hold knowledge that belongs to your own organization, such as a review procedure or a reporting workflow.